To keep things tidy, a cloud engineer named Daniel created a new bucket in the same region as his game studio's servers. Registering it with Anthropic fails: HTTP 400, with `unsupported_region` in `error.details.error_code`.

Daniel is calling the Claude API's Create External Storage endpoint, `POST /v1/organizations/external_storage`, which is in beta and needs `efs-2026-10-01` in the `anthropic-beta` header. It registers a bucket in the organization's own cloud account. The code means that the value of `provider_config.region` is not a region where External Storage is available, so he needs a bucket in a region that is.

For Google Cloud Storage, the region must be one of the single regions that the setup guide lists, such as `us-east5`; dual-regions and multi-regions aren't supported. For Amazon S3, activating the storage also fails if Anthropic can't use buckets in that region.